How does Go code know that a tool-using conversation with Claude has finished? In the beta tool runner of the Claude API's Go SDK, each step returns a message and an error. Handle the error first, then break out of the `for` loop when the message is `nil`. The stepping method is `runner.NextMessage(ctx)`, and the runner comes from `client.Beta.Messages.NewToolRunner`, which takes the tools and an `anthropic.BetaToolRunnerParams` value. This example uses Claude Opus 5.6, an existing `getWeather` tool, and a limit of 10 iterations.

```go
runner := client.Beta.Messages.NewToolRunner(
	[]anthropic.BetaTool{getWeather},
	anthropic.BetaToolRunnerParams{
		BetaMessageNewParams: anthropic.BetaMessageNewParams{
			Model:     anthropic.ModelClaudeOpus5_6,
			MaxTokens: 1024,
			Messages: []anthropic.BetaMessageParam{
				anthropic.NewBetaUserMessage(anthropic.NewBetaTextBlock(
					"Is it windy in Chicago?",
				)),
			},
		},
		MaxIterations: 10,
	},
)

for {
	message, err := runner.NextMessage(ctx)
	if err != nil {
		log.Fatal(err)
	}
	if message == nil {
		break // conversation complete
	}
}
```